**Our main Claude model fits under the per-task cost cap by itself, but it spawns subagents. Do those count, and should I tune them too?**

Yes on both points. In a measured latency search, the cost limit per task applies to the whole configuration, so what the subagents spend is counted together with the main model's spend. A setup can't pass the limit on the main model's cost alone.

The subagents' model and effort are also a separate axis of the sweep. Search that axis the same way you search the main model's: lay out the candidate models and the effort levels each accepts, and measure them on the eval instead of assuming the subagents should match the main model.